**`EnvironmentWorker` entrypoints: signal wiring in three SDKs**

`EnvironmentWorker` installs no signal handlers, so a per-session entrypoint for self-hosted Claude Managed Agents (beta) maps SIGINT and SIGTERM to cancellation itself. Python cancels a task around `handle_item()`. TypeScript passes `signal: controller.signal` and calls `controller.abort()` from `process.once` handlers. Go derives its context from `signal.NotifyContext(ctx, os.Interrupt, syscall.SIGTERM)`. The Python version:

```python
task = asyncio.create_task(EnvironmentWorker(client, workdir="/workspace").handle_item())
loop = asyncio.get_running_loop()
for signum in (signal.SIGINT, signal.SIGTERM):
    loop.add_signal_handler(signum, task.cancel)
with contextlib.suppress(asyncio.CancelledError):
    await task
```